**Expecting a company-wide view from the server's page**

A backend developer at a sailing-charter marketplace signs in to the web page on the company's new self-hosted Claude Managed Agents server. She looks around for the things that she knows from platform.claude.com, doesn't find them, and wonders whether a sync has failed.

No sync has failed, because she is in a different console. The Claude Console lives at platform.claude.com. The console on a self-hosted server is separate: it is a webpage that the company's own server serves at the same address as its API, and it shows only what is on that server. If the charter app calls `https://cma.example.com`, this console is at `https://cma.example.com/`. There she can work with that server's agents, sessions, environments, credential vaults, memory stores, and skills, as far as her role allows.